`output-300k-2026-03-24` is a beta header for the Message Batches API that raises the output limit to as many as 300k tokens. Nine models support it: Claude Opus 5.5, Claude Opus 5, Claude Opus 4.8, Claude Opus 4.7, Claude Opus 4.6, Claude Sonnet 5.5, Claude Sonnet 5, Claude Sonnet 4.6, and Claude Haiku 5.5. Claude Fable 5.2 does not appear among them.